Ninety percent is the result when users accept 45 proposals from Claude Code's Edit tool and reject 5: the two counts total 50, and 45 divided by 50 is 0.9. Repeat the same division for the MultiEdit, Write, and NotebookEdit tools, each with its own pair of counts. The figure is the tool acceptance rate, computed as `accepted / (accepted + rejected)` from the `tool_actions` counts in Claude Code Analytics API records.